**Forum threads with no end**

Home mechanics paste links to car-repair forum threads into a diagnosis app. Most threads are short, but a few run for years of replies and make input tokens spike.

The web fetch tool on the Claude API accepts `max_content_tokens`, which limits how much fetched content enters the context. Text beyond the limit is truncated by the tool:

```json
{
  "type": "web_fetch_20250910",
  "name": "web_fetch",
  "max_content_tokens": 20000
}
```

Two caveats matter for this app. First, the limit is approximate, so the input tokens actually used can differ from the configured number by a small amount. Second, it covers text content only. When a mechanic links a PDF service bulletin instead of a thread, the cap does nothing, because binary content such as PDFs is outside its reach.